Helper code in a concert-venue booking system blanks out the Claude API key whenever a job has to run under a token, once in the C# admin panel and once in the Go notification worker. A reviewer asks if those lines survive the upgrade to Claude API version `2026-10-21`.

They can go, because an override now replaces the credential. In the C# SDK v13, a credential passed in a `WithOptions` modifier replaces the client's, whichever kind it was, so `AuthToken = token` needs no `ApiKey = null` beside it. The cloud platform clients are the exception: they ignore an `ApiKey` or `AuthToken` set through `WithOptions`.

In the Go SDK v2, a credential option on a request replaces the client's credential for that request, so `option.WithHeaderDel("X-Api-Key")` is no longer needed next to `option.WithAuthToken`:

```go
client.Messages.New(ctx, params, option.WithAuthToken(token))
```